Tomás localizes a mobile app and wants one Claude Code command that takes a phrase and a target language as separate inputs. His first attempt handed Claude everything as one lump of text.

Skills in Claude Code can pick out a single argument by position. `$ARGUMENTS[N]` selects an argument by 0-based index, and `$N` is the shorthand, so `$0` is the first argument and `$1` is the second.

```yaml
---
name: translate
description: Translate a phrase for the app
---

Translate "$0" into $1.
```

Indexed arguments follow shell-style quoting, which means a multi-word value needs quotes to count as one argument. With `/translate "save your progress" German`, `$0` becomes `save your progress` and `$1` becomes `German`. In the same way, `/my-skill "hello world" second` expands `$0` to `hello world` and `$1` to `second`. Writing `$ARGUMENTS[0]` in place of `$0` gives an identical result.